**How long do we have to answer a Safety Case, and how do we see why it closed?**

*I heard we get a business week from when we first open the file. True?*

No. In Enterprise Frontier Safeguards (beta), you have 7 calendar days, counted from the file's `created_at`, the UTC time when Anthropic sent the case.

`status.type` is `open` or `closed`. The `status.reason` field appears only in a closed file. It's `null` when Anthropic gave no reason, and otherwise an object whose `type` is one of these:

- `responded`: Anthropic has your response.
- `window_ended`: no valid response arrived within 7 calendar days of `created_at`.
- `ended_by_anthropic`: Anthropic ended the case before those 7 days ran out.

Anthropic can add values to that list, so your code should cope with a reason it doesn't recognize.